The MCP Server Evaluation Guide, a reference in Anthropic's mcp-builder skill (anthropics/skills repository), says that evaluation questions must require deep exploration and must be difficult. It suggests multi-hop questions, which break into multiple sub-questions and sequential tool calls, with each step benefiting from information found earlier. Questions may also call for extensive paging through multiple pages of results, and they may require querying old data that is 1-2 years out of date in order to find niche information.